`"type": "browser_state"` marks the content block through which an application tells the Claude API's browser use tool (`browser_toolset_20260801`) which tabs exist. The block holds a `tabs` array and, optionally, a `state_changes` array for side effects of the call.

```json
{
  "type": "browser_state",
  "tabs": [
    {
      "tab_id": "tab-1",
      "title": "Documentation",
      "url": "https://example.com/docs",
      "active": true
    }
  ]
}
```

Claude is never given this JSON directly. The API renders text from it, Claude reads that text, and Claude refers to each tab by its `tab_id`.